Sixty seconds after a session idles, the container serving it shuts down in the claude-quickstarts self-hosted Docker demo from Anthropic. Until then the container keeps the work-item lease alive with heartbeats and executes six tools for the agent: `bash`, `read`, `write`, `edit`, `glob` and `grep`. It also fetches the agent's skills, which appears in the log as `downloaded skill ...`. The process doing all of this is `ant beta:worker run`, set as the container's entrypoint.